A university department built two Claude plugins: a writing helper that suits all staff, and a grant budgeting tool meant for the finance group. Oluwaseun, the administrator, has been emailing lists of who should use which, and he also wants a say in what staff add on their own.

Plugin management in claude.ai organization settings, on a Team or Enterprise plan, handles both needs. An administrator sets an availability for each plugin, such as **Installed by default** or **Required**, and can set it for everyone or for user groups. Administrators can also control what members are able to add themselves.

Oluwaseun opens **Organization settings > Plugins & skills**, or **Plugins** if his organization settings list **Policy** as its own page. He sets the writing helper's availability for everyone and the budgeting tool's availability for the finance user group.